**Q: How do I add a plugin marketplace that's hosted on claude.ai to Claude Code? I'd like to put it in the project's settings so everyone gets it.**

Adding it works, but sharing it that way doesn't. On Claude Code v2.1.273 or later, find its name under `From claude.ai:` in the output of `claude plugin marketplace list`, then pass that name with `--claudeai`:

```bash
claude plugin marketplace add --claudeai claudeai-organization-library
```

The flag makes Claude Code read the argument as a hosted marketplace's name instead of a source. In this mode the command refuses both `--scope` and `--sparse`. The marketplace is hosted for your account and isn't declared in any settings file, so a project's `.claude/settings.json` can't share it.